**Q: New to Cowork here. I'd like Claude to stop prompting me whenever it updates my Microsoft 365 calendar, but I don't see Always allow. What's missing?**

Check an organization setting first. In Cowork, members can choose Always allow for Microsoft 365 connector write tools only when Allow "Always allow" for connector tools is on, and it is off by default.

Calendar updates have a second requirement. Changing an event is one of 11 Outlook, Calendar, and Teams tools limited for Team and Enterprise organizations that added the connector before November 9, 2026. For those tools, your admin must also have set that individual tool to Always allow. Ask your admin to check both settings. If your organization has enabled HIPAA, setting Always allow doesn't end the limit.